Home brewers using a fermentation-companion app keep one chat open per batch, logging readings and asking Claude questions for weeks. Many of those chats creep toward the context window limit, the cap on how much conversation the model can hold. The developer's fix deletes the oldest messages, which throws away the recipe discussed on day one.

When conversations regularly come close to the limit, server-side compaction is the Claude Platform feature meant for the job, and it is the primary context management strategy for long-running conversations. It summarizes earlier parts of the chat automatically on the server, so the conversation continues past the limit with a summary in place of the early turns.

Availability matters here: compaction is in beta, and it is offered for Claude 4.6 and later models and for Claude Mythos Preview. The app needs one of those models to use it.